**Q: I've got chunks from Bedrock's `converse_stream` reaching my chat frontend, so I'm done with the streaming part, right?**

Not quite. An application streaming Claude responses through Amazon Bedrock typically does two more things. First, it stores the complete message once streaming finishes. Because the text arrives in pieces inside `contentBlockDelta` events, you assemble it as you go, as in this Python loop over the `converse_stream` response:

```python
text = ""
for event in response["stream"]:
    if "contentBlockDelta" in event:
        chunk = event["contentBlockDelta"]["delta"]["text"]
        text += chunk
```

After the loop ends, `text` is the full message to save. Second, the application handles any errors that might occur during streaming, so plan for a problem arising while events are still coming in.